**Q: Cowork in the cloud and Dispatch: under the BAA or not?**

Neither one is covered. On Claude Enterprise, Cowork in the cloud (which members start on the web or in the Claude mobile app) and Dispatch (the Cowork agent that runs tasks in the background) are available to use, but they fall outside Anthropic's Business Associate Agreement (BAA).

Their availability also changes with one setting. Once the organization applies the HIPAA configuration to Claude Code (local mode) and Cowork (local mode), which brings sessions on members' own computers under the BAA, both Cowork in the cloud and Dispatch stop being available. They are either usable without BAA coverage or, with the configuration applied, not usable at all.